**Q: How do I see which Slack workspaces are connected to Claude Tag, in Python? Do I need to page through results?**

Use the Claude Tag API (beta, Claude Enterprise organizations only) through the Python SDK, with your Enterprise Admin API key in `ANTHROPIC_API_KEY`:

```python
client = anthropic.Anthropic()

workspaces = client.beta.organization.claude_tag.slack_workspaces.list()

for workspace in workspaces:
    print(f"{workspace.id}: {workspace.slack.workspace_id}")
```

No paging code is needed, because the loop fetches further pages as it goes.

Each item has type `slack_workspace` and carries two identifiers. The `id` field is the Claude Tag API's own ID, such as `slws_011CZkZnWa7xPc3uJfZe5LgT`. The `slack.workspace_id` field is Slack's ID, such as `T01ABCD2EFG`, and that is the one you copy when setting up a channel.